`DELETE /v1/organizations/telemetry_destinations/{destination_id}`, the Claude API's beta endpoint for deleting a telemetry destination, performs an irreversible operation. A telemetry destination is a target that the API sends spans to, and after this call succeeds the deleted destination can't be read, it can't be listed, and it can't be restored. Its workspace list is deleted along with it.